Array position doubles as the repetition number in a hillclimb `state.json` (claude-api skill, schema v2). A variant's runs on one case are listed as a `RepResult[]`, and an entry with no explicit number takes its index in that array. Here the two entries count as reps 0 and 1:

```json
{
  "baseline": [
    { "scores": { "correct": 0 } },
    { "scores": { "correct": 1 } }
  ]
}
```

The field being defaulted is `rep`. It is 0-based, and the adapter that writes the file may set it or leave it out.